`AnthropicException` sits at the top of the exception hierarchy in the Anthropic C# SDK, since the SDK's exceptions extend it. Two of its subclasses separate the main kinds of failed Claude API calls. `AnthropicApiException` is thrown when the API returns an error response, and `AnthropicIOException` is thrown when the SDK can't connect to the API. Catching the base class covers both of them, along with the SDK's other exceptions. Here `parameters` is a `MessageCreateParams`:

```csharp
try
{
    var message = await client.Messages.Create(parameters);
}
catch (AnthropicException e)
{
    Console.WriteLine(e);
}
```